**My laptop dropped off the company VPN, and now Claude refuses to show our organization. Do I need to file a ticket with IT?**

Probably not yet. If your organization uses IP allowlisting (a beta feature that accepts covered requests only from approved IP ranges), a disallowed address gets the page **Your current network can't access this organization**. Start by getting back onto a network that is on the list, such as the VPN or your office network, and then click **Try again**. Some screens have no **Try again** button, and in that case you reload the page instead. If you're still blocked, ask an admin or owner on a listed network to add your address. In a Claude Enterprise organization, that has to be an owner or primary owner.